**I'd like to process results one page at a time**

*My Go job should handle a page of message batches as a group before moving on. Auto-paging hands me single items. What's the alternative in the Anthropic Go SDK?*

Call the plain `.List()` method. `client.Messages.Batches.List()` fetches a single page as a standard response object, with the items in `page.Data` and helper methods such as `.GetNextPage()`. You decide when the next page is requested. Loop while `page` is not `nil`, then check `err` after the loop:

```go
page, err := client.Messages.Batches.List(context.TODO(), anthropic.MessageBatchListParams{
	Limit: anthropic.Int(20),
})
for page != nil {
	for _, batch := range page.Data {
		fmt.Println(batch.ID)
	}
	page, err = page.GetNextPage()
}
if err != nil {
	panic(err.Error())
}
```